**Fast mode blocked by the network, provider or environment**

Fast mode can be off for reasons unrelated to the account's plan. An availability check still in progress is reported as `pending`, and one that failed to reach `api.anthropic.com` as `network_error`. When Claude Code can't tell whether fast mode is available, it reports `unknown`. A provider with no fast mode yields `not_first_party`. Setting `CLAUDE_CODE_DISABLE_FAST_MODE`, or using a model region on Google Cloud's Agent Platform that lacks fast mode, yields `disabled_by_env`. TypeScript Agent SDK apps read these codes from `fast_mode_disabled_reason` on `SDKResultMessage` (Claude Code v2.1.219 or later).